**One memory store and one list of sessions per dream**

Each dream, the Claude API's asynchronous memory-reorganizing job, reads a single memory store and a single list of sessions. A request cannot name two stores or split its sessions over two entries, and it cannot omit either entry. Several sessions go together in one object of `type: "sessions"` under `session_ids`, while the store goes in an object of `type: "memory_store"` under `memory_store_id`. Both objects belong in the `inputs` array of the beta endpoint `POST /v1/dreams`.

```json
"inputs": [
  {"type": "memory_store", "memory_store_id": "memstore_..."},
  {"type": "sessions", "session_ids": ["sesn_...a", "sesn_...b"]}
]
```

The IDs shown are placeholders.